As a latency technique on the Claude API, `max_tokens` is blunt. The parameter sets a maximum on generated length, and the API simply stops the response at that point, possibly in the middle of a word or sentence. It is usually most appropriate for multiple-choice or short-answer responses, in which the answer comes right at the beginning of the output.